A municipal library system has collected software in three languages: a PHP catalog site, a Ruby interlibrary-loan tool and a Rust barcode service. Its lone developer wants each one to call Claude using the library's Google credentials, without hand-coding token handling three times.

Claude Models on Google Cloud (Anthropic managed), the Claude API operated by Anthropic through a Google Cloud project, has a beta client for each language. The latest releases should be installed:

```bash
composer require anthropic-ai/sdk google/auth   # PHP
gem install anthropic googleauth                # Ruby
cargo add anthropic --features google-cloud     # Rust
```

```php
use Anthropic\GoogleCloud\Client;

$client = new Client();
```

```ruby
client = Anthropic::GoogleCloudClient.new
```

```rust
let client = anthropic::platforms::google_cloud::Client::from_env()?;
```

PHP and Ruby each install a second package next to the SDK (`google/auth`, `googleauth`), whereas Rust switches on the `google-cloud` feature of the `anthropic` crate.